# Decision Guide: Where Approval Gates Go in a `build-agent` Skill

An approval gate is a point where a skill stops and waits for the business owner's say-so. The `build-agent` skill, part of Anthropic's Small Business plugin in the anthropics/knowledge-work-plugins repository, has Claude write new reusable skills for owners, and it sets limits on gating in both directions.

**Does the step send or spend?** Then it needs a gate. Claude is told never to build something that sends or spends without approval gates, and the rule has no exception: "Ever, regardless of what the owner asks for." Steps that publish or delete also need gates.

**Did the owner hesitate at this step?** Then it needs a gate as well, since hesitation marks a judgment call.

**Is the step neither consequential nor ambiguous?** Then it runs without asking. Claude is told not to gate every step, because "Nine approvals is worse than doing it by hand."

**Is the placement or phrasing of a gate still unclear?** The skill has three reference files, and one of them addresses this question directly:

- `reference/skill_authoring.md` covers the structure, the frontmatter and where approval gates belong.
- `reference/capture.md` covers getting a complete picture of the task without an interrogation.
- `reference/gotchas.md` covers the failure modes that produce a skill nobody uses.

The two limits differ in kind. The warning against over-gating is about usefulness, since constant permission requests make a skill more trouble than the manual task. The ban on ungated sending and spending is absolute and holds even against the owner's direct request.